Nulls throughout a Slack channel's `settings` in a Claude Tag API read can simply mean that the channel stores little of its own, since a default read leaves out inherited values. Setup and update responses likewise report only stored values, and this can't be changed. The switch for `GET` requests is `include_inherited`, which is `false` unless set. Attaching it to a setup or update request returns `400`, and so does a non-boolean value. The Claude Tag API is a beta limited to Claude Enterprise organizations.